The last setup step for signing in with Claude, which is in beta, gets the sign-in option itself reviewed. It starts with two preparations: the Claude button on the login page becomes visible to all visitors, and the developer moves to the organization's default workspace in the Claude Console. The submission covers the MCP connectors whose servers use the OAuth app, and the developer selects them. The control is found by opening the app from **OAuth apps** and looking under **Connectors** on the **Settings** tab, where it reads **Submit for review**.